**Q: New to Claude. Is there one place that teaches everyday use from start to finish?**

Yes, look at Claude 101 on Claude Academy. It is listed under "Start here" and teaches you to use Claude for everyday work.

Claude 101 begins with your first conversation and with effective prompting, meaning how to write requests to Claude that work well. From there it moves on to four further topics: projects, artifacts, skills, and connected tools. Because it runs from the very first exchange through those features, it fits a newcomer who wants a broad grounding in Claude for daily tasks.